**Q: I figured a big file read only costs tokens on the turn when Claude reads it. So why does my input count stay high for the rest of the run?**

A tool's output doesn't leave after that turn. With the Claude API, each result is appended to the conversation as a `tool_result` block, and that block counts toward the input-token budget on every subsequent turn, even once the agent has processed it and moved on. Four reads of about 27,000 tokens each keep weighing on all later requests.

For re-callable tools such as file reads, API queries and search, carrying the verbatim text forward is often unnecessary, since the agent can call the tool again if needed. Tool-result clearing, available as the `clear_tool_uses_20250919` context edit, removes those old results.